Where your requests are routed needs a second look before Claude Opus 5.6 (`claude-opus-5-6`) goes live on a cloud platform. Endpoint and regional prefix are the two things to verify on Amazon Bedrock. A deployment hosted on Anthropic is the thing to create on Microsoft Foundry. Both tasks apply regardless of the model you are leaving. Switching to a global or multi-region endpoint applies to Claude Models on Google Cloud (Google managed), when the starting model is Claude Opus 4.1, 4.5, or 4.6.